# The AI Fluency Ecosystem: Mindsets, Skills and Access

Claude Academy's tutorial "Building AI-fluent organizations" gives leaders a framework for organizational transformation with AI. It rests on three levers, together called the AI fluency ecosystem.

**Mindsets** are what people believe about AI: what it can do, what it can't, and where it belongs in their work.

**Skills** are a person's ability to complete complex tasks with AI. They show up as task success, meaning how often the task comes out right.

**Access** is what people can use. It runs from the models themselves to the features that the organization has switched on.

## What came before

Early work on AI fluency took a different approach. It catalogued behaviors that an observer could spot in an AI conversation, such as clarifying the goal or identifying the audience. Those behaviors are still decent coaching pointers for someone getting started. They are no longer an effective way to measure fluency at scale, however, because model intelligence has improved enough that AI can now handle some of them without the user.

## How to read the framework

The three levers are interconnected parts of one system, so a leader considers them together. The ecosystem is not a rubric. It has no finish line and no "good rating" to earn. A leader who is building a culture of AI fluency uses it to set strategy.